**Code review: switching a cURL script to a Bedrock bearer token**

*Change under review.* A shell script calls Claude in Amazon Bedrock with cURL. The author is moving it from signed requests to a bearer token, which AWS labels an Amazon Bedrock API key. The change adds an `Authorization` header but keeps the `--aws-sigv4` option, the `-u` option and the `x-amz-security-token` header.

**Comment 1: drop the signing parts.** A token takes the place of signing each request. Delete `--aws-sigv4`, `-u` and `x-amz-security-token`. Either of these headers carries the token:

```
x-api-key: <token>
```

```
Authorization: Bearer <token>
```

**Comment 2: keep the path.** The script posts to `/anthropic/v1/messages` on the `bedrock-mantle` endpoint, with a body in the Messages API shape that the Claude API uses. That is correct. The code comment that mentions `InvokeModel` should go, since `InvokeModel` and `Converse` belong to the `bedrock-runtime` endpoint.

**Comment 3: reconsider the token type.** The description says the token is long-term with no expiration date. Such a token never expires and acts with the permissions of the IAM user it belongs to. AWS recommends long-term tokens only for exploration, and this script is scheduled for regular use.

**Comment 4: reconsider the switch itself.** The script could already sign requests. Bearer tokens are intended for software that cannot sign, and they rank last of the three authentication paths because AWS recommends temporary AWS credentials and signing whenever possible.